**`CLAUDE_CODE_REMOTE_SESSION_ID` in Claude Code**

`CLAUDE_CODE_REMOTE_SESSION_ID` is an environment variable that Claude Code fills in by itself when it runs as a cloud session. Its value is the ID of the current session. You read this variable and do not need to assign it. Its purpose is to let you construct a link that points back to the session's transcript.

```bash
echo $CLAUDE_CODE_REMOTE_SESSION_ID
```